**Reading null values from `anthropic_beta_bedrock_agent`: a guide**

A configuration that uses the `anthropic_beta_bedrock_agent` data source, part of the public beta Anthropic Terraform provider, can receive null for several attributes of a Managed Agents agent on Amazon Bedrock. The meaning of null depends on the attribute.

*If `archived_at` is null,* the agent has not been archived. Otherwise the attribute holds the time of archiving. It sits alongside `created_at`, the time version 1 was created (identical on every version), and `updated_at`, the time the retrieved version was written.

*If `description` or `system` is null,* nobody has set that value yet. The first describes what the agent does, and the second is the system prompt.

*If `multiagent` is null,* the agent is single-threaded. A non-null value is the multiagent orchestration configuration.

*If `created_by` is null,* no creator was recorded. When present, it identifies the caller that created the agent as an `iam_user_actor`, `person_actor`, `role_actor` or `root_user_actor`, and it is the same on every version, so reading another version will not reveal a different creator.

*If `resource_arn` is null,* the agent was created without an ARN of its own. A non-null value belongs to the agent rather than to an IAM role, and it never changes.

*If `execution_identity` is null,* the agent was stored with no role. This is the only case in which that attribute is null, and no request can create an agent in that state.

Two list attributes round out the configuration: `tools` shows the tool configurations with every default filled in, and `skills` shows the folders of skills available to the agent.